Making the Model Context Protocol (MCP) stateless at the protocol layer takes two complementary changes. One drops the `initialize` handshake, so that version and capability information is carried per request rather than negotiated a single time for a session; that change is SEP-2575. The other eliminates sessions themselves, together with the `Mcp-Session-Id` header; that change is SEP-2567, created 2026-03-11. SEP-2567 treats capability and version negotiation as already addressed by SEP-2575.